**Q: We're planning to feed some very long transcripts to Claude Sonnet 5.5 through the API, and before I design the chunking I'd love a hard number. How many tokens can one prompt hold?**

The maximum prompt length on Claude Sonnet 5.5 (`claude-sonnet-5-5`) is 1,000,000 tokens. That figure appears in the error returned in the Claude Cookbook's extended thinking example, which sent an oversized prompt with `thinking={"type": "adaptive"}` and `max_tokens=20000`. The API responded with a 400 error reading `prompt is too long: 1800065 tokens > 1000000 maximum`.

Leave room for output when you size your chunks. Input tokens plus `max_tokens` must fit in the model's context window, and thinking tokens (the reasoning Claude Sonnet 5.5 produces before its final answer) count towards both `max_tokens` and the context window.